A data analyst changes an option inside Claude Code, closes the terminal, and finds the old behavior back the next day. He checks his user settings file, `~/.claude/settings.json`, and confirms he can write to it, so file permissions aren't the explanation.

Two causes are left to rule out. The first is that the change was meant for one session only. A value passed with the `--settings` flag, for instance, lasts a single session and is never written to a file. The second is that a level with higher precedence sets the same key. The shared project file `.claude/settings.json`, the project local file `.claude/settings.local.json`, the command line and managed settings from his organization all rank above user settings.

Running `/status` in Claude Code shows which files were loaded, which narrows down where a competing value could come from.